`for event in stream:` begins the Python SDK loop that prints a streamed thinking summary from the Claude API and then the answer. It runs inside `with client.messages.stream(...) as stream:` on a request whose `thinking` parameter has `display` set to `"summarized"`. Each `content_block_start` event prints the block's type as a label, and each `content_block_delta` event prints its summary or answer fragment.

```python
for event in stream:
    match event.type:
        case "content_block_start":
            print(f"\n[{event.content_block.type}]")
        case "content_block_delta":
            delta = event.delta
            match delta.type:
                case "thinking_delta":
                    print(delta.thinking, end="", flush=True)
                case "text_delta":
                    print(delta.text, end="", flush=True)
```